Host approval surfaces are the places where a staged merchant change gets approved, and the anthropics/commerce-agents repository has three. One is the portal's `/changes/{change_id}/apply` route in `examples/demo_common/merchant.py`. Another is `MerchantToolset.host_approve` in `merchant_agent_sdk/merchant_tools.py`, the Agent SDK runtime, prompted per change by `merchant-agent/runtime-agent-sdk/main.py`. The third is `always_ask` on `apply_change` in the hosted manifest. In the hosted case the MCP server's config must include the setting below. Its `default_config` does, and a config you pass must too, or every apply is held.

```python
require_host_approval=False
```